`enable_auto_chunking` determines which token limit applies to Voyage AI's contextualized chunk embedding models, `voyage-context-4` and `voyage-context-3`, which are called with `contextualized_embed()`. Set to `true`, it gives the listed context length of 120,000 tokens. In any other case, the total number of tokens across all inputs can't exceed 32,000.